**`base64.b64encode` for local image files**

`base64.b64encode` is the Python function that the Claude Cookbook image tutorial (March 3, 2024) uses to prepare a local picture for the Claude API. The file is opened in binary mode with `"rb"` and its bytes are read. Those bytes go through `base64.b64encode`, and `.decode("utf-8")` turns the result into a string. That string becomes the `data` field inside the image block's `source` object.

```python
import base64

with open("../images/sunset.jpeg", "rb") as image_file:
    binary_data = image_file.read()

base_64_encoded_data = base64.b64encode(binary_data)
base64_string = base_64_encoded_data.decode("utf-8")
```